# When the right Claude API latency change is no change

A latency lever earns its place only where the wait matches it. Four common situations on the Claude API show a familiar lever doing little or nothing.

Consider first a short prompt. Prompt caching lets repeated prompt content be reused between calls, and it affects both dollars and seconds, but not equally. With a short prompt the bill may fall a great deal while the time gained is too small to see. The latency case for caching is a long prompt read again on every call. There caching is the first step, and trimming or deferring input tokens the task doesn't use is the second.

Steady traffic is the second situation. Pre-warming, keep-alives and a longer cache duration exist for the first request after a quiet spell. A service that never goes quiet, or whose prefix is short, pays for them, since all three are billed, and gains nothing.

Third come near-instant tools. When tools are slow, the time between Claude calls can be cut by running independent read-only calls concurrently, starting them as they finish streaming, caching repeats and adding timeouts. A custom tool that takes minutes is the case for async tools. A tool that returns almost at once leaves little to recover and is a case to skip. Tools with side effects or a required order call for care, and with async tools their output must be handled safely.

The last situation is a workload with nobody waiting on it. Such work is outside latency optimization altogether. It belongs with Batch Processing and the cost optimization workflow, `cost-optimize`.